**Q: Which version of Claude's computer use tool brought scrolling, triple-clicking and holding the mouse button? And did it need a header?**

That was `computer_20250124`, released on February 24, 2025. The updated computer use tool added new command options including `hold_key`, `left_mouse_down`, `left_mouse_up`, `scroll`, `triple_click`, and `wait`. For your list, the relevant ones are `scroll`, `triple_click`, and the pair `left_mouse_down` and `left_mouse_up`.

It did need a header: the tool required the `computer-use-2025-01-24` beta header. Note that the tool name uses underscores and a compact date, while the header uses hyphens. The `bash_20250124` and `text_editor_20250124` tools from the same release required no beta header.